# Worked Example: Why a Promising AI Project Gets Marked Wait

This hypothetical case applies the `ai-readiness` skill from the private-equity plugin in Anthropic's financial-services GitHub repository. The skill has Claude assess each portfolio company as Go or Wait, with a note on what unblocks a Wait.

Suppose a portfolio company has a large apparent opportunity in cleaning up its sales records with AI. The review materials reveal three things: the company cannot produce a clean customer list, no manager has asked to lead the work, and management tried a similar project earlier that didn't stick.

**The customer list.** The skill's position is that data, far more often than models, is the binding constraint. A company unable to supply a clean customer list should begin with a data cleanup, and AI is not its first project. The instruction to Claude on this point is short: "Say so plainly."

**The missing owner.** Ownership is what the skill calls the real gate, and it expects a quick win lacking an internal owner to die in 90 days. Since no one on this management team wants the project, the skill requires a Wait. The size of the dollar estimate does not change that result.

**The earlier attempt.** Failed pilots count as signal under the skill. Before proposing the same thing again, Claude is to find out why management's previous effort didn't stick.

Following the skill, the entry for this company reads Wait. Its note names the data cleanup and an internal owner as what unblocks it, and the cause of the earlier failure has to be learned before the idea is proposed again.